**Questions about changing and removing resources in Anthropic's beta API**

*Which HTTP method updates a resource?*
For Claude Tag Bundle Domains, agents and sessions, it is `POST` on the resource's own path. Update Bundle Domain is `POST /v1/organizations/claude_tag/bundles/{bundle_id}/domains/{domain_id}`, Update Agent is `POST /anthropic/v1/agents/{agent_id}`, and Update Session is `POST /anthropic/v1/sessions/{session_id}`. A `GET` on each of those paths returns the resource through Get Bundle Domain, Get Agent or Get Session.

*Must a Bundle Domain update repeat every field?*
No. A Bundle Domain allows or blocks requests to hosts for a Claude Tag Bundle, and any field left out of its update stays unchanged, including fields within `match`. The identifier is kept. Changing `action` is the special case, because `ports`, `methods`, and `path_patterns` must be sent along with it.

*What happens to requests after a Bundle Domain is deleted?*
Delete Bundle Domain is `DELETE` on the domain's path. From then on, anything else that covers those requests decides them, whether the deleted domain had allowed or blocked them.

*How are agents and sessions archived or deleted?*
Archive Agent is `POST /anthropic/v1/agents/{agent_id}/archive`, and Archive Session is `POST /anthropic/v1/sessions/{session_id}/archive`. Delete Session is `DELETE /anthropic/v1/sessions/{session_id}`.

*Where are agents and sessions created and listed?*
Create Agent and List Agents are `POST` and `GET` on `/anthropic/v1/agents`. Create Session and List Sessions use the same two methods on `/anthropic/v1/sessions`. An agent's versions come from List Agent Versions at `GET /anthropic/v1/agents/{agent_id}/versions`.